While sketching a helper for a wine cellar app, a developer writes `{"type": "url", "url": label_url}` as a content block and wonders why nothing in it says "this is a picture of a label."

The draft is missing a layer. In the Claude Messages API, a picture travels in an image content block, which has two `type` fields at different depths. The outer one is always `"image"` and identifies the kind of block. The inner one lives in a nested `source` object and names the delivery method: `base64` for encoded bytes, `url` for a web address, or `file` for an image uploaded through the Files API.

The developer's draft is really the inner object, so it needs wrapping (Python):

```python
block = {
    "type": "image",
    "source": {"type": "url", "url": label_url},
}
```

Changing delivery methods later alters only what is inside `source`.